A team lead is preparing a starter Visual Studio project so that new hires can begin video work on day one. She needs to know which folders the compiler should search for header files.

For the Zoom Video SDK for Windows, the Build Errors Guide in the Zoom plugin (in Anthropic's knowledge-work-plugins repository) lists three. They go under C/C++ → General → Additional Include Directories:

```
$(SolutionDir)SDK\h
$(SolutionDir)SDK\h\helpers
C:\vcpkg\packages\jsoncpp_x64-windows\include
```

The first folder holds SDK headers such as `zoom_video_sdk_api.h`, and the second holds the SDK's helper headers. The third points to the jsoncpp library as installed through vcpkg at `C:\vcpkg`. The guide notes that when jsoncpp is not installed or not in the include path, the build fails with error C1083 on `json/json.h`.